Looking up a client, reviewing or updating a task, and capturing a note can all be done from inside a Claude conversation, provided two things are in place. The person must hold an active account with Nevis, a wealth management platform listed in the Claude marketplace, and must have connected the Nevis MCP connector, which is what lets Claude work with Nevis.